**Cancel a dream: which role?**

*Claude Models on Google Cloud (Anthropic managed). Who can cancel or archive a dream? Is the role all I need?*

Admin or User can, but a role alone isn't sufficient. Dreams is a research preview feature, so you have to request access to it.

On the IAM side, the write operations require `roles/claude.user` or `roles/claude.admin`:

- `dreams.cancel`: `POST /v1/dreams/{dream_id}/cancel`
- `dreams.archive`: `POST /v1/dreams/{dream_id}/archive`
- `dreams.create`: `POST /v1/dreams`

The read operations, `dreams.get` (`GET /v1/dreams/{dream_id}`) and `dreams.list` (`GET /v1/dreams`), are in those two roles and also in `roles/claude.viewer`. A Viewer can look at dreams but can't create, archive or cancel them.